When someone asks Claude for a draft in a Slack group DM, the organization pays for that work, and the person's own seat is not billed. "The work bills to your organization, not your seat," says Anthropic's changelog entry of October 2, 2026. The entry concerns Claude Tag, through which Claude is added as one of the people in a group DM and given requests with an @Claude mention.